Working on a remote server over an SSH tunnel, an astronomer signs in to the Claude Science desktop app with a code, since the browser sign-in couldn't return. He pastes a code from a tab left open earlier, and the app says it was issued for an earlier sign-in attempt.

For that message, or one saying the code wasn't recognized, he selects **Open on web** again, approves access, and pastes the whole new code. If the app says `PKCE state missing or expired` instead, he selects **Back** and repeats the sign-in steps: **Paste code instead**, **Open on web**, approve access, copy the whole code, paste it, and select **Continue** if needed. The desktop app has closed, with access ending December 16, 2026 (January 8, 2027 for Enterprise), and Claude Science is now in Claude.